**Q: We've got a non-seasonal product with no promo, but we want a 30-day forecast. Would the StockPilot forecasting skill still bring in the subagent?**

Yes, the horizon alone is enough. In Anthropic's StockPilot workshop, the `forecasting` skill sends a task to Path B, its name for spawning a forecaster subagent, when any one of these holds:

- The horizon is longer than 14 days.
- `is_seasonal` is 1.
- `promo_next_month` is 1, or the task mentions a promo.
- Recent sales show a visible trend break.

Thirty days exceeds the 14-day limit, so the product flags being 0 changes nothing. Likewise, a short forecast for an unflagged product goes to the subagent if its recent sales show a visible trend break.